"Same job, new rules" is a chapter of Anthropic's guide "The Founder's Playbook: Building an AI-Native Startup." It argues that the founder's job in the AI era has not changed: find a real problem, build something that solves it, and scale it into a company that matters. What has changed, in the chapter's view, is the path to get there. Across the four stages of Idea, MVP, Launch and Scale, it says, AI compresses quarters into weeks.